`get_current_datetime` is a simple Python tool function that gives Claude the current date and time. It takes a `date_format` parameter and returns the current timestamp in that format:

```python
from datetime import datetime, timedelta

def get_current_datetime(date_format="%Y-%m-%d %H:%M:%S"):
    return datetime.now().strftime(date_format)
```

The Claude with Amazon Bedrock course presents it as a first tool because it follows key principles: a descriptive name, a well-named parameter with a sensible default, and a return value that is exactly what the name promises.